Audio engineer Ingrid adjusts the settings of a Zoom stream and gets back the number 20. She changed several options at once and wants to know which one was refused.

In Zoom RTMS, code 20 is STATUS_INVALID_MEDIA_AUDIO_SAMPLE_RATE. The RTMS_STATUS_CODE enum of result codes, documented in the partner-built Zoom plugin for Claude, has a general code, 17 STATUS_INVALID_MEDIA_PARAMS, for invalid media params. Codes 18 to 39 name the invalid item by media type, in this order:

- Audio, 18–24: params, content type, sample rate, channel count, codec, data option, send rate.
- Video, 25–30: params, content type, codec, resolution, data option, FPS.
- Deskshare (screen share), 31–35: params, content type, codec, resolution, FPS.
- Transcript, 36–37: params, content type.
- Chat, 38–39: params, content type.

Each block opens with params and then content type, so 20 is third in the audio block: the sample rate.